A developer wants to pull the branch name out of her pipeline's identity token and store it under a label of her own. She spots a promising field in the request that sets up Claude API access, fills it in and receives a 400 error.

The field is `attributes` on the beta Create Federation Rule endpoint, `POST /v1/organizations/federation_rules`. It is described as a map of CEL expressions in the form `{name: expr}` for extracting named values from claims, but it is not yet supported. Any non-empty value is rejected with a 400 error, and the `attributes` field of a returned federation rule is always null. The parameter is optional, so she removes it from the body. If her real aim is to restrict access by branch, `match` does that:

```json
"match": {
  "claims": {
    "ref": "refs/heads/main",
    "repository_owner_id": "987654321"
  }
}
```